**`retrieve_metadata`, `list` and `delete` on `client.files`**

`client.files` in the Anthropic Python SDK offers Files API operations beyond downloading, and they apply to files generated by Agent Skills. `retrieve_metadata` returns details such as `filename` and `size_bytes` for one file. `list` can be iterated to see all files, each with `filename` and `created_at`. `delete` removes a file by its ID.

```python
client = anthropic.Anthropic()
file_id = "file_011CNha8iCJcU1wXNR6q4V8w"

file_info = client.files.retrieve_metadata(file_id=file_id)
print(f"Filename: {file_info.filename}, Size: {file_info.size_bytes} bytes")

for file in client.files.list():
    print(f"{file.filename} - {file.created_at}")

client.files.delete(file_id=file_id)
```